**Q: To save time, a customer built their S3 setup from the Terraform file shown in Anthropic's Enterprise Frontier Safeguards documentation. Will it pass when I press Test setup?**

It won't. An Amazon S3 setup for Enterprise Frontier Safeguards (EFS) that is made from the published copies fails **Test setup**, whether it came from the Terraform file or the CloudFormation template. Those copies show the placeholder `o-xxxxxxxxxx` where Anthropic's AWS organization ID belongs, and they exist only so that the role policies can be reviewed.

Your customer should run the file from the Create in AWS step of the **Connect storage** dialog box. Its commands already include your organization ID and the customer's user profile ID. Ask them not to carry over any trust policy from the published copies.